A practice that handles patents and open source should never be asked for a brand-guidelines document, and a trademark-only practice should never see the patents question about jurisdictions. Likewise, a patent-only practice skips the marks question. Areas already chosen are not asked for again; they pre-fill the practice-area mix, with a volume follow-up limited to those areas. These rules trim Part 3 (practice documents), Part 2 (jurisdiction footprint) and Part 1 (practice-area mix) of the interview run by the cold-start-interview skill in the ip-legal plugin of Anthropic's claude-for-legal repository.